'Unknown skill' is a fixed label rather than a name that someone chose: the Claude API assigns it to the literal 'unknown' bucket row in skill usage results. In the same results, a plugin skill's readable name appears with the 'plugin:' prefix removed. Claude Enterprise organizations meet both behaviors when they call Get Skill Usage, `GET /v1/organizations/analytics/skills`, using a key with the `read:analytics` scope, and both belong to the `skill_display_name` field.